For a Claude Platform application that depends on caching, two capabilities deserve a look before they are switched on. Clearing content from the context has an effect on the prompt cache, and that clearing is the job of Context Editing. The other capability is a tool whose use comes with a cache interaction of its own: Tool Search.